"Deploying Claude Enterprise with Confidence," a Claude Academy course, is written for a learner who is in the Claude Enterprise admin console every week. The course describes that person's regular work as opening connectors, reading the analytics dashboard, deciding which team gets access next, and revisiting spend caps.